**I'm writing a parser for `usage.iterations`. Can I count on the same fields in every entry, including the model name?**

Five fields appear in all entry types of the beta Messages API (`POST /v1/messages`) besides `type`: `cache_creation` (which can be null), `cache_creation_input_tokens`, `cache_read_input_tokens`, `input_tokens` and `output_tokens`.

The `model` field is the one that varies:

- `message` (a sampling iteration) has `model`, and it can be null.
- `advisor_message` (an advisor sub-inference) has `model`.
- `fallback_message` (the fallback-model attempt that served the response) has `model`.
- `compaction` (a compaction iteration) has no `model` field.

Branch on `type` before reading `model`, and allow for `usage.iterations` itself being null.